A fixed `sleep` was the workaround in a toy retailer's restore script: scale the servers down, pause for a guessed interval, then rename the databases. The retailer's gift-recommendation agents run on self-hosted Claude Managed Agents on Kubernetes.

`kubectl` can wait on the pods directly. This step comes after the dispatcher is stopped and the sandbox pods are ended in every environment. With the server's Deployment name in `$server`, scale it to zero and wait up to 90 seconds for its pods to be deleted:

```bash
server=$(kubectl -n cma-server get deployment -l anthropic.com/role=server -o jsonpath='{.items[*].metadata.name}')
kubectl -n cma-server scale deployment/$server --replicas=0
kubectl -n cma-server wait --for=delete pod -l anthropic.com/role=server --timeout=90s
```

An empty `$server` calls for checking that `kubectl` points to the right cluster. Once the servers are gone, a database administrator can rename the databases.